A science writer is drafting a piece on the lab methods that changed biology. She has the obvious names but wants less celebrated ones, along with a principled reason for grouping them together.

The Optimization Function Selection skill in Anthropic's bio-research plugin (repository anthropics/knowledge-work-plugins) gives both. Its Technology Development framework rates a technology on how widely it will be used and how critical it is for the application. Those that are high on both axes it labels "Game-Changing."

The skill lists GFP, CRISPR and AlphaFold as "the famous ones." It then adds three more to the same group: lentiviral delivery, cell sorting and massively parallel sequencing. It describes the group as "Technologies we cannot imagine living without." For the writer, the common thread among all six is the combination of broad use and criticality.